The workspace ID has been verified as correct, and Claude Platform on AWS still replies with 403. Since that status proves the call got to the server, the SDK client was built and did send its request. With a wrong `workspace_id` ruled out, attention moves to the permissions of the AWS identity behind the call. Look at what the calling principal is allowed to do and check for a missing IAM action.